To rename a storage bucket that an organization has set up as External Storage in the Claude API, or to remove its name entirely, send a POST request to `/v1/organizations/external_storage/{external_storage_id}`, with the ID of the storage in place of the last path segment. Both jobs, renaming and clearing, go through this one route. It is called Update External Storage and belongs to the Claude API's beta organization endpoints.